**Lecture notes: two levels of omission in a Managed Agents update**

An update to a Claude Managed Agents agent (`POST /v1/agents/{id}`) treats silence differently depending on where it occurs.

*Top level.* A field missing from the request body keeps its stored value. A caller changing only the prompt sends only `system`. Among the scalars (`model`, `system`, `name`, `description`), a supplied value takes the place of the old one. Two of them, `system` and `description`, accept `null` as an instruction to clear, while an agent's `model` and `name` have no cleared state.

*Inside `model`.* The field can be an object carrying the model `id` together with settings such as `effort` (a level: `low`, `medium`, `high`, `xhigh` or `max`) and `inference_geo` (a pin, `"us"` or `"global"`, on the geography that serves model requests). Once a request supplies that object, its fields are replaced together, and only `effort` gets special handling. Take this stored value:

```json
{"id": "claude-opus-5-6", "effort": "high", "inference_geo": "us"}
```

| Request | Effort afterwards | Geo pin afterwards |
|---|---|---|
| no `model` field | `high` | `us` |
| `"model": {"id": "claude-opus-5-6"}` | `high` | cleared |
| `"model": {"id": "claude-opus-5-6", "inference_geo": "us"}` | `high` | `us` |
| `"model": {"id": "claude-opus-5-5"}` | default of `claude-opus-5-5` | cleared |

Rows two and three show that an unchanged `id` carries an unstated `effort` forward, whereas the pin lasts only when `inference_geo` is repeated. Row four shows the limit of the exception: with a new `id` and no `effort`, the level falls back to the new model's default.